"Nothing here is worth changing" is a valid result of a Claude API cost-optimization pass. It can arise on a small bill, where the honest shortlist of cost levers may be empty because no lever's potential savings would repay the work of validating it. The finding counts as a success, not a failure of the review, and it should be reported plainly to the application's owner.